**An orchestrator holds our AWS credentials and launches a serverless function that calls Claude Platform on AWS. What credential should it hand over?**

Give the function a short-term API key, a time-limited bearer token generated from the orchestrator's AWS credentials, instead of provisioning a long-lived key in the AWS Console. Short-term keys are meant for this split, where the process making API calls is separate from the process holding AWS credentials. An LLM gateway, or a tool that supports bearer-token authentication but not SigV4 (AWS Signature Version 4 signing), is in the same position.

Check first whether the split is real. If the function could generate the token itself, it already has SigV4 credentials, and signing requests with SigV4 is usually the simpler choice.